**Once my Claude Tag Bundle has a credential, sessions can only do GETs against that service, right? And it works from every tool?**

Neither assumption holds. A Bundle credential is a secret that the Bundle stores for an outside service. After you add one, for example through the Claude API's beta Create Bundle Credential endpoint, sessions using that Bundle may call the credential's hosts and paths with any HTTP method, writes and deletes included. Claude Tag attaches the credential to those requests.

The coverage has limits in an Anthropic-hosted environment. There, this behavior does not extend to Claude's fetch tool, and it does not extend to GitHub API requests or Git operations on GitHub.